A list of dynamic workflow runs in a Claude Managed Agents (beta) app needs a key, a title and perhaps a subtitle for each row. The key is the `workflow_run_id`, recognizable by its `wrun_` prefix. The title is the run's `name`, which the model may have written or the server may have assigned. For the subtitle there is `description`, with the caveat that it is `null` if the workflow gives none. All three values are delivered on a single event, `workflow_run.created`.